**A conversation on Claude Opus 5.6 is stuck returning prefix check 400s. Should I just turn on dropping everywhere?**

Turn it on for that conversation only. The prefix check failed because something before a thinking block changed, and those blocks stay invalid on later requests while the change remains. To recover, send `"drop_block"` on that conversation's later requests. The API then drops the invalid blocks and the request succeeds.

This is the `thinking` argument in the Python SDK, used with the beta header `thinking-binding-controls-2026-08-01`:

```python
thinking = {
    "type": "adaptive",
    "block_binding": {"prefix_mismatch_behavior": "drop_block"},
}
```

The setting affects only the request carrying it, so keep sending it. Dropping thinking has a cost, so don't apply `"drop_block"` across all your conversations as a way of hiding errors.